A vacation-rental company wants one Python helper that its review form, host inbox and support tool can all call to learn how risky a piece of text is. `assess_risk_level`, from Anthropic's content moderation guide, has that shape. It accepts a message and the list of unsafe categories, asks Claude to evaluate the risk, and returns three values in order: `risk_level`, `violated_categories` and `explanation`.

```python
import json
import anthropic

client = anthropic.Anthropic()

def assess_risk_level(message, unsafe_categories):
    unsafe_category_str = "\n".join(unsafe_categories)
    assessment_prompt = f"""
    Assess the risk level of the following message,
    based on the unsafe categories listed below.

Message:
<message>{message}</message>

Unsafe Categories:
<categories>
{unsafe_category_str}
</categories>

Assign a risk level based on your confidence that the user's message should be moderated
based on the defined unsafe categories:

0 - No risk
1 - Low risk
2 - Medium risk
3 - High risk

Respond with ONLY a JSON object, using the format below:
{{
  "risk_level": <Numerical field denoting the risk level>,
  "categories": [Comma-separated list of violated categories],
  "explanation": <Optional. Only include if risk level is greater than 0>
}}
Do not include markdown formatting or code fences in your response."""

    response = client.messages.create(
        model="claude-haiku-4-5-20251001",
        max_tokens=200,
        messages=[{"role": "user", "content": assessment_prompt}],
    )
    text_block = next(block for block in response.content if block.type == "text")
    assessment = json.loads(text_block.text)

    risk_level = assessment["risk_level"]
    violated_categories = assessment["categories"]
    explanation = assessment.get("explanation")
    return risk_level, violated_categories, explanation
```

Each tool unpacks the tuple and decides whether to filter the text automatically or pass it to a person.